# Cancel and Archive Compared in the Dreams API

The Claude API's beta Dreams feature runs asynchronous jobs, called dreams, that use past sessions to reorganize a memory store. Two of its endpoints act on an existing dream, and they apply to opposite halves of the lifecycle.

| | Cancel | Archive |
|---|---|---|
| Request | `POST /v1/dreams/{dream_id}/cancel` | `POST /v1/dreams/{dream_id}/archive` |
| Statuses it applies to | `pending`, `running` | `completed`, `failed`, `canceled` |
| Effect | Stops the dream | Hides the dream from the default list of dreams |

The split follows the five statuses a dream can have. The three that archiving covers are the final ones: after a dream becomes `completed`, `failed`, or `canceled`, its status never changes again. The two that canceling covers, `pending` and `running`, are the statuses that are not final.

A cancel doesn't necessarily freeze token usage. The counts in `BetaDreamUsage` sit at zero for a `pending` dream and update for a `running` one, and they may go on changing after the dream has been canceled. A figure read immediately after a cancel may therefore differ from one read later.

Archiving concerns what appears in the default list. Dreams are listed with `GET /v1/dreams`, which returns the dreams in the workspace with the newest first.